**Why spans go missing after an agent finishes normally**

An agent built on the Claude Agent SDK can run to completion, shut down without error, and still leave its final spans absent from the tracing backend. The explanation lies in how the underlying Claude Code CLI exports OpenTelemetry data. Records wait in a batch until the next export interval arrives. At a clean exit the CLI tries to push out the remainder, but it only waits briefly. If the collector answers too slowly, that time-limited flush ends first and the spans are dropped.